One test tells a developer whether reasoning ahead of the answer is likely to help a Claude API task: does the result depend on a series of steps? A math problem does, and so do writing code, carrying out an analysis, and running an agent. For work of that kind, the feature that helps most is Claude's thinking, in which Claude works through the problem before replying.